**Q: Prerequisites for the Cloudflare Worker self-hosted sandbox quickstart?**

The demo in anthropics/claude-quickstarts, under `managed-agents/self-hosted-sandboxes/cloudflare-worker/`, needs five things:

- Node 20+
- a Cloudflare account
- the `ant` CLI, version 2.0 or later
- `jq`
- authentication for the CLI

The authentication requirement can be met in either of two ways. You can log in once:

```sh
ant auth login
```

Alternatively, you can have `ANTHROPIC_API_KEY` exported in your shell. During setup and testing, the `ant` CLI creates the environment, the demo agent and a test session, and `jq` pulls resource IDs out of the `claude-lock.json` lockfile.